A technical writer dreads each software release, because every tutorial picture has to be retaken and checked for changes. The MacCoss Lab automated this for Skyline, its protein analysis software, which has 2,000+ tutorial images. According to Anthropic's article on the lab, screenshot reproduction became fully automated and nearly 100% reproducible. The lab extended the system with Claude Code to add two features: diff-only views and pixel change amplification. Claude also wrote an MCP server in C# so that it can "see" these diffs. MCP integrations are what Brendan MacLean, Skyline's principal developer, recommends building where Claude needs access to real data, and here that data is the image differences.